**Q: Most of our customers qualify for zero data retention and a few don't. Is it fine to keep everyone in one Claude workspace and track who's who in our own database?**

No. A platform that offers zero data retention (ZDR) to its customers, called end customers, has to keep two streams of requests apart for the models that its Platform Zero Data Retention terms cover. Requests for eligible end customers go through a workspace with ZDR. Requests for end customers who aren't eligible go through a separate workspace that has 30-day retention. Your database can decide where each request is routed, but it can't replace the split. On Amazon Bedrock, Claude Models on Google Cloud (Google managed), and Microsoft Foundry, the same split uses separate AWS accounts, projects, or subscriptions.